# Worked example: moving a form-filling agent from the desktop to the browser

A team built a Claude API agent that copies order details from one web tab into a form in another. The first version used the computer use tool, with this JSON `tools` array:

```json
{
  "tools": [{ "type": "computer_toolset_20260801" }]
}
```

The declaration was correct. This toolset entry takes neither a `name` nor display dimensions, coordinates follow the pixel space of the screenshots the application returns, and individual actions can be disabled through `configs`. The complaint was speed.

**Diagnosis.** Computer use is the most general of the Anthropic-provided tools and the slowest, because Claude typically needs a fresh screenshot after every batch of actions. It is meant for cases where nothing narrower fits. The team listed each step: read an order page, switch tabs, fill in fields, submit. No step left the browser, and for tasks contained in webpages the browser use tool is the closer fit.

**Change.** The new array is:

```json
{
  "tools": [{ "type": "browser_toolset_20260801" }]
}
```

The browser entry likewise has no `name`. Its `configs` field switches off individual member tools, which are the separate tools that make up the toolset.

**What the application now does.** It drives a browser that it controls, and it returns screenshots or page state to Claude.

**What Claude can now call.** Clicks and typing remain available. Page-aware member tools join them, including `get_page_text`, `read_page`, `find` and `form_input`. With these, Claude can act on element references as well as on pixel coordinates.